**`all_token_list` and Untracked tokens in tres-asset-balance-validation**

According to the tres-asset-balance-validation skill in the TRES Finance plugin for Claude Code, DeBank's `all_token_list` covers all chains. A token held on a chain that is not configured in TRES Finance therefore appears in the skill's report as "Untracked", the status for an asset found in DeBank but not tracked in TRES. The skill adds that small dust amounts can also end up as Untracked in TRES.